The setup component does four things under programmatic access, one of two credential modes for MCP tunnels on Claude Platform (research preview). It authenticates to the Tunnels API through Workload Identity Federation, fetches the tunnel token, generates a CA and server certificate locally, and registers the CA with Anthropic. Physically it is the `setup` binary shipped inside the `mcp-proxy` image, and it provides `renew-cert` as well. Helm runs it as a pre-install hook Job, while Compose exposes it as the `setup` service profile.